One helper in a theater's season-scheduling job was waiting for the booking app to answer a question about a venue, and then it turned up as `terminated` although the app had never closed it. The developer suspected a bug in his own code.

The server did it. In Claude Managed Agents (beta), a workflow run executes a program that the agent wrote to run many agents, each in a session thread, and the server archives those threads. Each is archived no later than the end of its run, and possibly sooner, once it returns its result or the run is finished with it. A thread that is still running or waiting on the client at that point is stopped first.

An archived thread isn't removed: it stays in the thread list with status `terminated`. The booking app needs no archiving code for a run's threads.